**Q: My CRM shows a healthy dollar total on our open deals, and I was feeling pretty good about it. I assume growth-pulse counts that toward what we earned this month?**

It doesn't. The growth-pulse skill in Anthropic's Small Business plugin treats deal value in the CRM as a forecast, not revenue, and it tells Claude never to present weighted pipeline as money earned. The warning in the skill's data-sources reference reads: "Careful with deal value. It is a forecast, not revenue."

For revenue, the skill looks to other systems. It lists QuickBooks as best for realized revenue, the number that ties to the books, while HubSpot deals feed funnel views such as conversion and win rate.